**Q: How can I tell from telemetry which retention window Claude Code used, and whether a 30 is our setting or a fallback?**

Two attributes on the `claude_code.retention_sweep` OpenTelemetry event (v2.1.227 or later) answer this. `period_days` is the number of days the cleanup sweep started with: `cleanupPeriodDays` from merged settings, after any change made by a `settings.read` hook. If the key ends up unset, the value is `30`.

`used_default` distinguishes the cases. It is `"true"` when `period_days` fell back to `30` and `"false"` otherwise, so `"true"` on a complete event means the 30-day default applied.

On events where `result` is `"skipped"`, `period_days` shows what the sweep would have used, calculated only from the settings sources Claude Code managed to read.